**Is Claude only for the office staff at Charm Industrial? I can't picture the field crews having any access to it.**

Field operators have access as well. Charm Industrial, the carbon removal company, integrated Claude into Slack, which gives those operators instant access to operational knowledge, according to Anthropic's case study on the company. Workers can ask about safety protocols, maintenance procedures and technical specifications directly where they work. The case study lists this field operations support as one of Charm's key Claude implementations, alongside research and development and marketing automation.